Someone preparing a healthcare presentation or pharmaceutical content with Anthropic's theme-factory skill will find both listed among the best uses of a single theme. The same list includes technology solutions, clean tech and winter sports, making five uses in all. The theme recommended for these subjects is Arctic Frost, whose definition is `skills/theme-factory/themes/arctic-frost.md` in the anthropics/skills repository on GitHub.